# How to move off [Retiring] Intuit QuickBooks, with a worked example

Suppose a business owner uses the [Retiring] Intuit QuickBooks connector in Claude together with some automations and skills. The connector's marketplace listing says that it will stop working in January 2027, and it sets out the order for leaving it.

**Step 1: connect the replacement.** The owner connects Intuit QuickBooks. An accountant in the same position would connect Intuit Accountant Suite [Beta] instead. The retiring connector stays connected at this point.

**Step 2: migrate automations and skills.** The listing places this step after the new connection is made. In this example, the owner reviews each automation and skill for references to tools of the retiring connector. One automation handles transaction imports and one skill deals with company details, so the owner looks for these four listed names:

```
quickbooks-transaction-import
quickbooks-import-status
company-info
quickbooks-profile-info-update
```

A second skill reviews outstanding balances and revenue. It draws on the retiring connector's A/R (accounts receivable) and A/P (accounts payable) aging, which show who owes the business money and which bills are coming due. It also uses the breakdown of sales by customer or product to find what is driving revenue. The owner migrates this skill along with the others.

**Step 3: disconnect.** With the migration finished, the owner disconnects from [Retiring] Intuit QuickBooks. The listing puts this action last, after both the new connection and the migration.